**`scope` and `source` in `spend_summary`**

`scope` and `source` are two fields of the `spend_summary` object in the example response of the Claude API's Get Spend Limit Increase Request endpoint. Both are objects, and the example gives them the same two keys: `type`, set to `"user"`, and `user_id`. This excerpt shows them side by side:

```json
{
  "scope": {
    "type": "user",
    "user_id": "user_01WxYzAbCdEfGhJkMnPqRsTu"
  },
  "source": {
    "type": "user",
    "user_id": "user_01WxYzAbCdEfGhJkMnPqRsTu"
  }
}
```